**Does my app have to email the invitee and set a deadline?**

*So I'm wiring up Claude Enterprise invites through the Admin API, and I was about to write my own welcome mail and expiry timer. Necessary?*

Neither is needed for the invite to work. Creating an invite with `POST /v1/organizations/invites` sends an invitation email, and the server assigns the `expires_at` value. The invite reads as `pending` at first. If the recipient accepts, the status becomes `accepted` and the person becomes a member of the organization. If `expires_at` passes first, the status becomes `expired`. To track where an invitation stands, call `GET /v1/organizations/invites/{invite_id}` with a key that has the `read:members` scope.